The zoom-video-sdk-react-native skill belongs to the partner-built Zoom plugin, a Claude plugin kept in the anthropics/knowledge-work-plugins GitHub repository. It is intended for React Native apps that need fully custom mobile video session experiences built on Zoom Video SDK. Its description names four ingredients of that work: the `@zoom/react-native-videosdk` package, event listeners, helper-based APIs and backend JWT token flows.